At the end of each quarter, a publishing tool's developer moves the editing agent's outdated formatting note out of the active folder. Her current routine copies the text into a new note under an archive folder and then deletes the original.

One call does this job in Claude Managed Agents memory stores, the beta feature that gives agents persistent notes across sessions. Each note, or memory, sits at a `path`, and updating that `path` renames or moves it. The request goes to the memory update endpoint, `POST /v1/memory_stores/{memory_store_id}/memories/{memory_id}`. In the Python SDK, with `mem` as the note and `store` as the store that contains it:

```python
client.beta.memory_stores.memories.update(
    mem.id,
    memory_store_id=store.id,
    path="/archive/2026_q1_formatting.md",
)
```

No `content` argument is needed here, because the update endpoint accepts a new path alone.